Usage credits are a feature of Claude's Team and seat-based Enterprise plans. Each Standard or Premium seat comes with an included usage limit, and usage credits let a member who has reached that limit carry on in Claude, Claude Cowork and Claude Code without being blocked. Members do not set them up themselves: enabling and purchasing usage credits is done by an organization Owner or Primary Owner.